**Why does the MCP Inspector need an API token at all? It's just a local debugging UI in my browser.**

The browser page is only the front half. The MCP Inspector v2 web client is a browser app backed by a Node server, and that server owns the MCP connections. It can start stdio processes when asked to, and the Inspector holds real credentials while it works. Control of the backend therefore means the ability to launch programs on your machine. The API token separates that process-spawning capability from every other program, script or host that can reach the backend's port. Treat the Inspector as a developer tool with live credentials and live processes, and keep the token check in place.